**How do I get back to an old Cowork task if search won't find it?**

*I need to pick up a task I ran before my account moved to unified Claude.*

Look for it by name in **Recents** (claude.ai/chats). If your account has the new look, find it in **Library**. Search in the unified Claude experience, where chat and Claude Cowork share one conversation, leaves out older Cowork tasks, but they can still be located this way. Your Cowork tasks open as they did before, so you can continue them. On Enterprise plans there is an exception: tasks that ran on your computer open read-only if your admin turns the **Cowork** setting off for your role or your organization.